Remove RBAC Group Member is the Claude API endpoint that takes one User out of one RBAC Group. A request uses the HTTP method DELETE and names both the group and the User in the path:

```
DELETE /v1/organizations/rbac_groups/{rbac_group_id}/members/{user_id}
```

It belongs to the RBAC Groups API, which only Claude Enterprise organizations can use. The endpoint has one limit on the groups it works with: when a group was provisioned by an identity provider, which gives it the source type `"scim"`, its membership cannot be changed through the API.